A **Sealed Safety Data storage** bucket that another workspace already sends data to can't confirm a new setup of Enterprise Frontier Safeguards (beta) on Claude Platform. Normally, new objects under `slab/` or `safeguards-data/slab/` appear once your bucket selection takes effect. In a bucket that is already receiving data, they don't show that this workspace's change took effect. Ask your Anthropic account team before you send real traffic.